# Architecture decision record: workspace layout for CMEK on Claude Platform

**Status:** Accepted

**Context.** We run two products on Claude Platform, a search assistant and a code helper, each in a workspace that already serves traffic. We are adopting customer-managed encryption keys (CMEK), so a key in our AWS KMS account will wrap the data keys that Anthropic uses to encrypt stored data. Most of our infrastructure is in Europe.

**Decision 1: one key for both products.** On Claude Platform a key protects a workspace, and one key can serve several workspaces. The same rule holds on Claude Platform on AWS and on Claude Models on Google Cloud (Anthropic managed). Which data the key protects depends on the product, so we will confirm coverage before adding any other Anthropic product.

**Decision 2: new workspaces.** Attaching the key to the existing workspaces could leave up to a day before it takes effect, with data written during that time staying under Anthropic's key. In a new workspace, a key attached before the first request takes effect with that request. We follow Anthropic's recommendation and create two new workspaces.

**Decision 3: name both workspaces in the key policy.** An AWS KMS key policy can name workspaces by compartment ID, a UUID that Anthropic assigns to each workspace for encryption. The workspace ID beginning with `wrkspc_` is a separate value and is not the one to use there.

**Decision 4: key region.** A key outside the US is allowed, but Anthropic processes all Claude Platform encryption operations in US regions, so a European key would cost some latency. We will pick from the lowest-latency regions that the AWS KMS setup page names.